**Which addresses the Claude Enterprise MCP tunnel proxy can reach**

*Before I deploy: one of our MCP servers is IPv6-only, and another sits on an address outside the private ranges. Can the proxy reach either?*

The IPv6-only server is out of reach, because the tunnel's proxy connects to MCP servers over IPv4 only. The second server can work after a configuration change. The proxy connects only to addresses inside an allowed range, and by default the allowed set is just the RFC 1918 private ranges. For any address outside an allowed range, the proxy doesn't connect and logs this message:

```
IP validation failed
```

You can allow another address range, so add one that covers the second server's IPv4 address.